**Ownership table: routing a federation `401` to the right team**

Three groups usually share a Workload Identity Federation setup on Claude Platform: the people who run the identity provider that issues JWTs, the administrators who manage issuers and federation rules in the Claude Console, and the developers whose workload exchanges the JWT for an Anthropic token. The exchange returns `401 authentication_error` for six listed causes. This table suggests who should look first.

| Cause | First owner |
| --- | --- |
| `iss` differs from the registered `issuer_url` | Administrators |
| JWKS (signing key set) fetch failed, is stale, or lacks the key | Identity provider team and administrators |
| `exp` is in the past | Identity provider team and developers |
| Claims fail the rule's `match` block | Administrators |
| Rule is nonexistent, archived, or not authorized for the JWT | Administrators |
| `workspace_id` omitted on a rule that spans workspaces | Developers |

Three rows need a note.

**Expiry.** Anthropic allows a 30-second skew window on `exp` and denies anything older. The provider must be projecting a fresh token, and the Anthropic SDK must be rereading the token file.

**Rule lookup.** The three situations share one error to prevent enumeration, so developers cannot tell them apart from the response. An administrator confirms the rule ID in the Console and checks that the rule is not archived.

**Workspace.** When a rule is enabled for all workspaces or for more than one, an exchange without a workspace appears in the Console's authentication history as `workspace_id_required`. Developers supply a `wrkspc_...` ID through `ANTHROPIC_WORKSPACE_ID` (SDK), the `workspace_id` body field (raw request), or a federation profile's `workspace_id` selected with `ANTHROPIC_PROFILE` (`ant` CLI).